**Q: On the Data retention page I can't tell whether I'm editing the whole org or a single workspace. Which view is for what when setting up Enterprise Frontier Safeguards?**

Look at the selector at the top of platform.claude.com/data-controls/retention in the Claude Console. With **Organization** selected, you add the bucket and encryption key for Enterprise Frontier Safeguards (EFS, in beta). Switch it to your EFS workspace to choose the **Enterprise Frontier Safeguards** card, the storage and the key for that workspace.

One gap to know on Claude Models on Google Cloud (Anthropic managed): Cloud Audit Logs doesn't record some edits made on this page. The unrecorded ones are changes to storage destinations, to the policy for new workspaces, and to a workspace's storage, key, or Anthropic Human Review.